**Q: I've run Claude Code on WSL for a while, and we never enabled Windows settings inheritance. So nothing on the Windows side can stop `/etc/claude-code` from being read, right?**

That isn't true on Claude Code v2.1.282 or later. On those versions, Claude Code on WSL skips `/etc/claude-code` in two situations involving unreadable Windows policy:

- A managed settings file exists under `C:\Program Files\ClaudeCode\` but can't be read.
- The HKLM value is too large to read.

The skip does not depend on `wslInheritsWindowsSettings`, the managed setting that turns on the Windows policy chain for WSL. It applies with the chain on or off. If your `/etc/claude-code` policy isn't taking effect, check whether that file is readable and how large the HKLM value is.